**Q: I assumed that a Celigo tool could only be called by an AI agent. Is that correct, and which skill in the Celigo plugin for Claude builds tools?**

No, AI agents are one caller among several. Celigo tools can be called from flows, APIs, AI agents, and MCP servers, among others. A Celigo tool resource is a reusable building block that encapsulates lookups, imports, transforms, and branching behind input/output contracts. In the Celigo plugin, which is listed in the Claude marketplace, the skill for building these resources is `building-tools`.